**`$scope->detach()` and `$span->end()`**

`$scope->detach()` and `$span->end()` are the two cleanup calls for an application OpenTelemetry span that wraps an Anthropic PHP SDK call. Here `$span` is the span your code started and `$scope` is the value returned by `$span->activate()`. Both calls belong in a `finally` block, detach first and end second, while the SDK call sits in `try`. The example uses the beta session events method.

```php
try {
    $client->beta->sessions->events->send(
        $session->id,
        events: [
            [
                'type' => 'user.message',
                'content' => [['type' => 'text', 'text' => 'Summarize the open issues']],
            ],
        ],
    );
} finally {
    $scope->detach();
    $span->end();
}
```